**The Protocol versions comparison for Server Cards**

**Protocol versions** is the comparison in which the MCP Inspector web client checks the `supportedProtocolVersions` field of a Server Card, the static JSON document that describes a remote MCP server. What the field is checked against depends on the connection's protocol era. On a modern connection, the Inspector uses the `supportedVersions` reported by `server/discover`. On a legacy connection, it uses the version that was negotiated. Mismatches show up in the differences table for Streamable HTTP and SSE connections, where the live value is authoritative. Card support dates from Inspector 2.21.0.